**Worked example: importing a memory and finding who last changed it**

Suppose a runbook already exists as a memory, meaning a text document at a path inside a memory store, and a team wants Terraform to manage it. The team uses `anthropic_beta_memory`, a resource of the Anthropic Terraform provider (GitHub repository anthropics/terraform-provider-anthropic). The provider is in public beta, so the team should expect that breaking changes may require edits to the configuration.

*Importing.* The import ID is composite. It consists of the memory store's ID, a slash, and the memory's ID. For a resource named `example_beta_memory`, the command is:

```shell
terraform import anthropic_beta_memory.example_beta_memory '<memory_store_id>/<memory_id>'
```

*Reading the timestamps.* The resource has two read-only times, both in RFC 3339 format. `created_at` records when the memory was created, and `updated_at` records when it was last changed. Neither field names the author of a change.

*Finding the current version.* The read-only `memory_version_id`, which has the form `memver_...`, is the ID of the memory version that holds the current content. The team cannot pick the newest version by looking for a marker, because memory versions have no flag for the latest one. It compares each version's ID with `memory_version_id` and takes the match.

*Finding the author.* That matching version has a `created_by` field, which shows who made the change that `updated_at` dates. The time therefore comes from the resource, and the author comes from the memory version that the resource references.